To trace Claude usage from inside an application with OpenTelemetry, a developer runs an install command that depends on the language in use and puts a tracer provider in place. Settings can then be adjusted in two places, namely options on the SDK and environment variables. This setup path on Claude Platform is called SDK tracing, as distinct from API tracing, which relies on adding a destination.